**Question (after a broken edit):** I added angle-bracket escaping to all my tools, and now my coding agent reads files full of `&lt;`. Did I overdo it? It runs async tools on the Claude Messages API.

**Answer:** You did. Skip escaping for text that Claude must see exactly, such as source code that it edits. Keep it for other third-party text, such as emails and tickets: replace `<` with `&lt;` and `>` with `&gt;` before the text goes into a result. In Python:

```python
def prepare(text, must_be_exact):
    if must_be_exact:
        return text
    return text.replace("<", "&lt;").replace(">", "&gt;")
```

With async tools, a slow call gets `status: "running"` and its result arrives later, which makes it easier for fake text to pass as that result. Escaping lowers this prompt injection risk but doesn't remove it.